# Decision guide: which Claude Code option fits the situation

Claude Code 2.1.89, 2.1.90 and 2.1.92 added several opt-in controls. Each answers a different need.

**Your organization wants Claude Code to start only with freshly fetched managed settings.** Use the policy setting `forceRemoteSettingsRefresh` (2.1.92). Startup is blocked until remote managed settings have been fetched, and a failed fetch makes the CLI exit. Weigh that fail-closed outcome before setting it.

**You work offline and `git pull` fails for the plugin marketplace.** Set the environment variable `CLAUDE_CODE_PLUGIN_KEEP_MARKETPLACE_ON_FAILURE` (2.1.90), which keeps the existing marketplace cache in that case. These first two options treat failure in opposite ways: one exits, and the other holds on to what is cached.

**You want rendering without flicker.** Opt in with the variable added in 2.1.89, which enables alt-screen rendering with virtualized scrollback:

```bash
CLAUDE_CODE_NO_FLICKER=1
```

**You miss thinking summaries in interactive sessions.** They have been off by default since 2.1.89. Put `showThinkingSummaries: true` in settings.json to bring them back.

**You want Remote Control sessions named differently.** From 2.1.92, the default prefix is your hostname, which gives names such as `myhost-graceful-unicorn`. Pass `--remote-control-session-name-prefix` to choose another prefix.

**One value to avoid.** `cleanupPeriodDays: 0` in settings.json triggers a validation error as of 2.1.89. In earlier versions it silently disabled transcript persistence.